An integration test at a bike-sharing company is flaky: it reads the newest access record, immediately asks for evidence that the record is logged, and sometimes gets "not found." This is a timing gap in the Access Transparency transparency log (beta), read through the Compliance API. An inclusion proof shows that an event sits at its position under a checkpoint, the signed statement covering all entries so far. An event can be served moments before a checkpoint covering its position is published, and the proof request then returns `404`.

A covering checkpoint follows shortly, so the code should wait briefly and retry instead of failing at once. It should also note when the event was first seen. A proof that is still unavailable a day later is an anomaly to escalate.